**Deciding whether a request fits the Superdesign plugin for Claude**

The Superdesign plugin, found in the Claude marketplace, ships with a skill named `superdesign`. The skill's description states when it should be used, and the plugin's listing states what it covers. Together they give a short set of questions for judging a request.

*Is the user asking for a design?* The skill's description says to use it whenever the user wants to design things such as a page, feature, flow or slide deck. A request to lay out a settings page or plan the screens of a sign-up flow matches those examples.

*Does the design already exist?* An existing design still fits. Both the plugin listing and the skill description cover redesigning as well as designing.

*What kind of output is wanted?* The listing names frontend UI, meaning the user interface, along with presentations and marketing graphics, all produced on the Superdesign infinite canvas.

*Is it a presentation?* Slide decks are among the skill's stated uses, and the listing says the plugin works with approved slide outlines.

*Will the result be revised?* According to the listing, Superdesign uses branchable drafts, and the user is the one who refines them. It also draws on project context.

*Does the choice of model matter?* The `superdesign` skill's description says its design work on the canvas comes with a choice of leading AI models.